The workflow of the earnings-analysis skill in anthropics/financial-services suggests web search queries for finding a company's latest earnings. The bracketed parts are placeholders for the company's name or ticker symbol:

```
[Company name] latest earnings results
[Company name] most recent quarterly earnings
[Ticker symbol] earnings latest quarter
```

Among its examples are "Nike latest earnings results," which it says returns the most recent quarter reported, and "AAPL most recent quarterly earnings," which it says shows the latest Apple earnings.